Integration engineer Kwame wants to send a web request that starts a build in an agent system, and he has been hunting for a URL to call. None exists.

The harness in Anthropic's archived repository riv2025-long-horizon-coding-agent-demo, meaning the system that runs the agent, exposes no HTTP endpoints. Its onboarding guide lists four channels that make up its interface:

1. AWS Bedrock AgentCore invocation: `invoke_agent.py` calls `bedrock_agentcore.runtime.invoke_agent()` with a JSON payload.
2. GitHub polling: `issue-poller.yml` polls the GitHub API for approved issues every 5 minutes.
3. SSM parameters, through which the agent reads and writes state.
4. Git: the agent's output is commits to the `agent-runtime` branch.

To request a build, Kwame opens a GitHub issue, which becomes eligible once an authorized approver adds a 🚀 reaction.